# Checklist: keeping track of Workspace spend in the Claude Console

This checklist is for a Claude Console organization that uses Workspaces, the spaces that separate API resources by use case, and wants to watch what they cost.

- [ ] **Cap monthly spend.** Go to platform.claude.com/settings/workspaces, select the Workspace, and click "Spend limits" in the panel that opens. Under Monthly limit, select "Change limit." The amount must be lower than the organization's limit. A Workspace with no limit set falls back to the organization's limit, and the default Workspace can't be given one at all.
- [ ] **Ask for an email at a chosen amount.** In the same "Spend limits" view, select "+ Add notification" under Email notification. The email is triggered when the Workspace's spend reaches the amount you specify.
- [ ] **Review usage.** The Usage page is at platform.claude.com/usage.
- [ ] **Review costs.** The Cost page is at platform.claude.com/cost.
- [ ] **Confirm who can see the numbers.** Someone with the Organization Billing role is automatically able to view cost, usage, and limit values for every Workspace. That person can also be upgraded to the Organization Admin role.
- [ ] **Know who has automatic access.** Organization Admins become Workspace Admin in every Workspace without being added by hand. Members with the Admin or Billing organization role cannot be removed from Workspaces.

For example, a finance lead who needs figures for twelve Workspaces can hold the Billing role once and see the cost, usage, and limit values for all twelve.